**Why a Managed Agents agent gets `url_not_allowed` or missing search results**

An agent in Claude Managed Agents receives `url_not_allowed` from `web_fetch`, or finds that `web_search` leaves out certain sites. The environment's network setting is one place to look. Self-hosted environments and `unrestricted` networking place no limit on the two tools, but a cloud environment set to `limited` networking does. There, a host has to match the environment's host list, and an empty list means no pages and no search results at all. That list is `allowed_hosts`, applied to both web tools since October 7, 2026.